**`gateway.replicaCount` on an MCP tunnel at capacity**

`gateway.replicaCount` is the Helm value you can lower to make room when a Claude Enterprise MCP tunnel is at capacity, the state in which a tunnel client is refused at the limit. Lower it and apply the change. The general remedy is to stop a tunnel client you don't need and stay below the tunnel maximum. A Helm install that has to run at the limit should change its rollout strategy.